**I only swap the tool list between Claude API turns and never touch the system prompt. That shouldn't break prompt caching, right?**

It does break it. Any byte change above a cache breakpoint (the `cache_control` marker that ends the cached prefix) incurs a new cache write, and a new set of tools counts just as a timestamp does. Two habits protect your hit rate. First, put dynamic content into the newest user turn, below the cached prefix. Second, leave earlier turns exactly as you originally sent them. A prefix can look unchanged to you while differing in a few bytes, so watch `usage.cache_read_input_tokens`. If it stays at zero, look for something volatile above the breakpoint.